# Pre-launch checklist: a tool worker that survives restarts

Use this list before shipping a process that executes custom tools for workflow runs in Claude Managed Agents (beta header `managed-agents-2026-04-01`). A workflow run is the server's background execution of a program that an agent wrote, and its agents work in their own session threads.

**Receiving calls**
- [ ] The worker reads the primary stream. Calls from a run's threads arrive there, and `session_thread_id` names the thread.
- [ ] It answers on arrival and never waits for `session.status_idle`, since the session can remain `running` while other threads are busy.
- [ ] It copies the event's `id` into `custom_tool_use_id` for results and into `tool_use_id` for confirmations. Go and C# spell these `CustomToolUseID` and `ToolUseID`, Java `customToolUseId` and `toolUseId`, PHP `customToolUseID` and `toolUseID`.

**Sending answers**
- [ ] Each request carries a single tool result. When the server refuses one event, it refuses the whole request, so a stale result could sink valid ones beside it.
- [ ] On a 400 for a result, the worker looks up the call's thread in the thread list and discards the result if the status is `terminated`. A result for a thread that the server has archived has no effect.
- [ ] A 200 for a tool confirmation isn't logged as "tool executed". A confirmation that comes too late gets 200 as well.

**Restarting**
- [ ] The worker assumes no replay. A new stream connection delivers only events emitted after it opened.
- [ ] It rebuilds its table of runs by listing the session's past events, because no endpoint lists runs.
- [ ] The listing uses a `types` filter with one entry per event type, and passes each `next_page` as `page` until `next_page` is `null` or missing.